**Question:** What status does an MCP proposal get if nobody sponsors it? And is there a time limit?

**Answer:** There is a status for exactly that case, called Dormant, and the period is 6 months. A Specification Enhancement Proposal (SEP) is the primary mechanism for proposing major changes to the Model Context Protocol (MCP), and a Dormant SEP is one without a sponsor that was closed after 6 months. Compare Draft, which describes a SEP that does have a sponsor and is under informal review. Dormant is also distinct from Rejected, a decision by the Core Maintainers, and from Withdrawn, a decision by the author.